**One tweak scored just under our quality bar on the eval. My teammate says anything below the bar is out. Is he right?**

That depends on the size of the miss. When many latency changes to a Claude API workload are weighed on an eval, a change is "dropped" for failing the quality bar only if it fails by more than the noise. The same margin applies to a limit on the second wait, the additional wait measure that some searches hold alongside the chosen one. A change is also dropped if it made the thing it targets measurably worse. If your tweak's quality is within the noise of the bar, its status is "can't tell", and it stays in play where the point estimate is favorable.